Storage in the container registry is nearly full at an architecture-visualization studio, and the quickest fix looks obvious: push the freshly built images for the render-queue agent and delete last release's. One of those older images has to stay.

When self-hosted Claude Managed Agents is upgraded on Kubernetes, the operator builds and pushes images from the new archive and tags them with its release number. The old sandbox image remains in the registry alongside them, because some existing sessions keep using it after the upgrade. The studio should free space elsewhere and exempt that image from any cleanup.

There is a second reason to hold on to older images in general. A rollback calls for the old archive, images and settings, so those are kept too.